Drafting a migration rulebook is shared work in Anthropic's Claude Code Migration Kit: the human makes the policy decisions, and Claude supplies facts by surveying the codebase. The draft begins as a copy of `templates/RULEBOOK.md` placed at `migration/RULEBOOK.md`. Before it comes the adaptation of a `scripts/depmap_*` script to the source ecosystem (`prompts/01`), and after it the gap inventory (`prompts/02`), with a separate gate closing each. With feasibility and the judge already signed off, this sequence is Step 1 of the `code-migration` skill.